**Four update bodies and what each one leaves behind**

Start with an organization webhook endpoint (beta, Claude API) that is enabled and receives `external_key.failed` and `external_key.recovered`. Each row applies one Admin API update, `POST /v1/organizations/webhooks/{webhook_endpoint_id}`, to that starting point. The field `enabled_events` holds the event types that the endpoint receives.

| Body | Result |
| --- | --- |
| `{"enabled_events": ["external_storage.failed"]}` | Only `external_storage.failed` remains, and both key events are gone |
| `{"enabled_events": ["external_key.failed", "external_key.recovered", "external_storage.failed"]}` | All three types are received |
| `{"enabled_events": []}` | The two key events stay, and deliveries continue |
| `{"state": "disabled"}` | Deliveries stop |

The first two rows show one rule: a list with entries takes the place of the old list and is never merged with it. The third row is the exception, since an empty list leaves the existing types alone. Apart from disabling, the only way to end deliveries is `DELETE /v1/organizations/webhooks/{webhook_endpoint_id}`.

The last row is reversed by `{"state": "enabled"}`. That body also works when Anthropic did the disabling, which happens after a redirect (`3xx`), a URL resolving to a non-public IP address, or persistent delivery failures. Events that occurred during the disabled period are skipped for good.

Some of these updates should be followed by a catch-up, in which you check the underlying resources for anything missed. Rows one and two qualify because they first add an event type, and re-enabling qualifies as well. An outage of the endpoint is the remaining trigger, alongside a routine interval such as once a day.